Thirty summaries at a 100,000-token trigger add up to an estimated 3,000,000 tokens. An application on the Claude Messages API can use that arithmetic to decide when a long task should end. After each paused summary it multiplies the number of pauses so far by the trigger size, and once the product meets or exceeds the budget it appends a user turn such as "Please wrap up your current work and summarize the final state." The test is `n_compactions * TRIGGER_THRESHOLD >= TOTAL_TOKEN_BUDGET`, an estimate built on threshold compaction (`compact_20260112`, beta `compact-2026-01-12`) with `pause_after_compaction` enabled.